**First steps for a safe `@zoom/rivet` upgrade?**

Start by pinning versions. The safe upgrade checklist for Rivet in the rivet-sdk skill of the Zoom plugin, a partner-built Claude plugin in anthropics/knowledge-work-plugins, opens with three items:

- Pin both the current and the target `@zoom/rivet` versions.
- Compare the TypeDoc module pages for changed constructor options and endpoints. The skill locates Rivet's TypeDoc under `zoom.github.io/rivet-javascript`.
- Validate the event names and payload fields that your handlers use.

Those three are the beginning of a five-item list. The remaining two items revalidate the OAuth install/callback flow with token persistence, and the per-module port and `/zoom/events` mapping.